The response to a Linked billing code exchange (Claude Platform OAuth, beta) gives your back end these values:

- `connection_id`: keep it with the customer's record, so that you can end the connection from your back end later.
- `access_token`: the customer's own token, distinct from your service account's. It bills only this customer, for up to 1 hour.
- `refresh_token`: gets new access tokens, and appears only if you asked for `offline_access`.

Treat both tokens as secrets. Nothing in the response identifies the organization that the customer linked.